**I'm fairly sure our code never touches old turns. Can we skip the history testing when adopting Claude Fable 5.2?**

Run it anyway if your code assembles the `messages` array. Claude Fable 5.2 applies a prefix check: when `system`, `tools`, or earlier messages have changed and the request sends thinking blocks back, the result is a 400 error. The prefix check test exists to surface such edits, and it should be run against `claude-fable-5-2` before production traffic moves over.

The step belongs in migrations from Claude Fable 5 and from Claude Opus 5.5 alike. Code that already passes the prefix check on Claude Opus 5.6 needn't be tested again, since Claude Fable 5.2 looks for the same edits. History managed by Claude Code, claude.ai, Claude Managed Agents, or the Claude Agent SDK is unaffected.